**Briefing: Accessibility, Research and Handoff Support in the Design Plugin**

**Subject.** The Design plugin in Anthropic's `anthropics/knowledge-work-plugins` repository offers slash commands, which the user invokes, and skills, which are domain knowledge that Claude applies automatically when relevant.

**Accessibility.** The `/accessibility` command accepts a design or a URL and audits it for WCAG compliance, color contrast, screen reader and keyboard navigation. Its output is a WCAG 2.1 AA compliance report that gives specific issues, severity and remediation steps. The Figma MCP connector and analytics for real usage data both enhance it. The `accessibility-review` skill audits designs and code against the same WCAG 2.1 AA standard.

**Research.** Interview transcripts, survey results or usability test notes go into `/research-synthesis`, and themes, insights and prioritized recommendations come out. Pasted transcripts are enough for it to run, and connected user feedback tools let it pull raw data. The `user-research` skill plans, conducts and synthesizes research such as interviews, surveys and usability testing.

**Handoff.** The `design-handoff` skill turns designs into comprehensive documentation for developers.

**Integrations.** The README lists five categories of MCP integration, the connections between Claude and outside tools:

- A design tool (Figma) lets the plugin pull designs, inspect components and access design tokens.
- User feedback tools (Intercom, Productboard) provide raw feedback, feature requests and NPS data.
- Project trackers (Linear, Asana, Jira) link designs to tickets and track implementation.
- A knowledge base (Notion) provides brand guidelines, design principles and a research repository.
- Product analytics (Amplitude, Mixpanel) provide usage data.

The full list of supported integrations is in `CONNECTORS.md`.